**`context.uiState.get` and `context.uiState.set`**

`context.uiState` is the backend interface to UI state, the persistent data behind custom components, in the email agent demo of anthropics/claude-agent-sdk-demos (TypeScript). It is available in the context that actions and listeners receive. `get` takes a state ID and a type parameter and returns the current state, and `set` takes a state ID and the new state and stores or updates it. Both calls are awaited.

```typescript
// Get UI state
const state = await context.uiState.get<MyState>(stateId);

// Set/update UI state
await context.uiState.set(stateId, newState);
```